**How can I spot SSH sessions that got past `refuse` without a confirmed sandbox?**

Look for `refuse_set` on the sandbox event in your collector. It lets you find Claude Desktop SSH remote sessions that started with `sshHostSandboxUnavailable` set to `refuse` and yet run without a confirmed sandbox.

Such sessions exist because `refuse`, which stops Code sessions on a host where your policy's sandbox can't start, has exceptions. Claude Code managed settings on the host can replace your policy, for example, and values such as `sandbox.enabled` set to `false` in managed settings can loosen the sandbox.